The Windsor.ai plugin for Claude is meant, according to its marketplace listing, for cross-channel reports, SEO (search engine optimization), social media, PPC (pay-per-click advertising), CRM (customer relationship management) and ecommerce. It works across one ad account or several. As an example, the listing says a single question can compare Meta Ads and Google Ads spend with GA4 (Google Analytics 4) sessions and Shopify or HubSpot revenue.